`read_timeout_seconds` on the Python MCP `ClientSession` sets a timeout for the MCP client. In a Claude Managed Agents (beta) self-hosted sandbox worker that wraps an MCP server as custom tools, it turns a hung tool call into an error result, giving a faster and clearer failure. Here `read` and `write` come from `streamable_http_client`:

```python
from datetime import timedelta
from mcp import ClientSession

ClientSession(read, write, read_timeout_seconds=timedelta(seconds=60))
```